**Why a busy row changes without a model call**

Fifteen seconds is the shortest gap between text updates on the row of an actively working Claude Code background session. Those frequent updates reuse recent output from the session itself, so they send no request to a model. Model-written text arrives on a different schedule: a Haiku-class model produces a new line at the end of each turn, plus a rewrite every few minutes if the turn runs long. Together these keep the row summary current in agent view, the research-preview session list opened with `claude agents`.